**Q: My MCP App's export worked when I tested it in Claude, so I can assume it works for everyone, right?**

Not safely. Claude doesn't offer downloads everywhere a view (one rendered instance of your app's UI) can appear, so check every time a view starts. After `app.connect()` resolves, read the host capability in the view's script:

```ts
await app.connect();
const canDownload = app.getHostCapabilities()?.downloadFile;
```

Here `app` is an `App` from `@modelcontextprotocol/ext-apps`. If `downloadFile` is set, show your export control. If it isn't set, offer the content another way, such as text that the user can copy. Calling `app.downloadFile` where Claude doesn't offer downloads makes the promise reject with code `-32601`, `Method not found`.